A support engineer, Farid, gets a message from a teammate: "I turned on the auto thing in Claude Code, and it doesn't behave the way you described." After a few exchanges he realizes they mean two different settings with similar names.

Auto-allow is a sandbox mode. It belongs to Bash sandboxing, which limits where Claude's shell commands can write and connect, and it makes Claude Code approve most sandboxed Bash commands for you. It appears in `/sandbox` as **Sandbox commands, with auto-allow**.

Auto mode is a permission mode, in which a classifier reviews Claude's actions.

Farid asks his teammate which one they changed, and which version they run. In Claude Code v2.1.345 and later, auto-allow doesn't approve commands in auto mode. On earlier versions, commands that auto-allow approves can skip the classifier.